**I set `user-invocable: false` on a Claude Code skill so Claude would leave it alone, and Claude ran it anyway. Is this a bug?**

It's working as designed; that field does the opposite of what you wanted. With `user-invocable: false`, you lose the ability to invoke the skill, while Claude keeps it. The field you need in the skill's frontmatter is this one:

```yaml
disable-model-invocation: true
```

It removes the skill from Claude's context entirely and keeps Claude from calling it through the Skill tool. By default, Claude can invoke any skill that lacks this setting, so each skill you want to hide this way needs the line in its own frontmatter.